**ActiveCampaign connector: tag tools**

The ActiveCampaign connector for Claude includes five tools with "tag" in their names on its Claude marketplace listing:

```
list_tags
get_tag
get_contact_tags
create_contact_tag
add_tag_to_contact
```

Adding tags is one of the tasks that the listing says users can do after connecting ActiveCampaign. Three of the five names begin with `list_` or `get_`, while the other two begin with `create_` and `add_`.